"Will this stage overwrite the opening chapters I already reviewed, or will it put its text somewhere else?" A principal investigator asks this before continuing with the clinical-trial-protocol skill from Anthropic's anthropics/healthcare repository. Step 3 of that skill writes its sections to a new file. Its work has five parts. It verifies that Step 2 is complete. It reads the protocol template, located through the metadata, along with the shared guidance. It synthesizes intervention-specific content for Sections 6-7. It creates `waypoints/03_protocol_intervention.md` to hold those two sections. Last, it updates the protocol metadata tracking file. The investigator will therefore find the intervention text in `waypoints/03_protocol_intervention.md`, a separate file from `waypoints/02_protocol_foundation.md`, where Step 2 placed Sections 1-5.